**Q: Two caching questions. Who decides where the breakpoint sits if I don't place it, and how do I find out why a request didn't hit?**

With automatic caching on Claude Platform, the placement is handled for you. You supply a single top-level `cache_control` field. The cache breakpoint, which marks the end of the cached prompt prefix, goes on the last cacheable block, and it moves forward as the conversation grows. That suits multi-turn chats where each request is longer than the one before.

For misses, use cache diagnostics. It compares a request with your previous one and reports the place where the prompt prefix changed, which explains why the cached prefix wasn't reused.